Screenshots pasted into a chat channel are how team leads at a property-management software company report Claude Code use today. An engineer wants a single URL that a script can query for the whole organization.

That URL is `https://api.anthropic.com/v1/organizations/usage_report/claude_code`. It is the endpoint of the Claude Code Analytics Admin API, and it tracks Claude Code usage, productivity metrics and developer activity across an organization. Each request returns one day's aggregated metrics, including sessions, lines of code, commits, pull requests, tool usage, tokens and estimated costs.

```bash cURL
curl "https://api.anthropic.com/v1/organizations/usage_report/claude_code?\
starting_at=2025-09-08&\
limit=20" \
  -H "anthropic-version: 2026-10-21" \
  -H "x-api-key: $ANTHROPIC_ADMIN_KEY"
```

The endpoint is available on the Claude API and requires Admin API credentials, here a Console Admin API key. Keys scoped to a single workspace don't work.